**Q: Can I group every Claude Code OTel metric by model?**

Plan on three of them. In Claude Code's OpenTelemetry (OTel) export, the `model` attribute is available on these metrics:

* `claude_code.token.usage`
* `claude_code.cost.usage`
* `claude_code.lines_of_code.count`

That gives you per-model views of tokens, approximate cost, and lines of code added or removed. Separately, all Claude Code metrics can be segmented by the standard attributes, the common set of attributes attached to Claude Code telemetry.

Commits are the case that catches people out. A per-model breakdown of commits can only be approximated, by joining against the token or cost metrics on `session.id`, because a single session can span more than one model.